**Q: Don't I have to look up each skill's name and load it by hand before plugin-dev can help me with hooks or MCP?**

That step isn't needed. In the Plugin Developer Toolkit (`plugin-dev`), which is for building Claude Code plugins, asking a question loads the relevant skill automatically. Examples of questions that do this are:

- "how do I create a PreToolUse hook?"
- "how do I set up an MCP server?"
- "what's the best plugin structure?"

These questions match three of the topics that the toolkit's 7 specialized skills cover: hook development, MCP server integration, and plugin structure. If you would prefer a guided workflow for creating a whole plugin, run `/plugin-dev:create-plugin`.